`starting_at` is the required parameter of the Claude Code Analytics API. It takes a UTC date in YYYY-MM-DD format, such as `starting_at=2025-09-08`, and the response holds metrics for that single day only, since the API aggregates daily. For consistency, metrics become available with a delay of up to 1 hour.